**Starting a sales process from nothing in monday**

Lena has just become the first sales hire at a catering startup. Nothing in monday tracks deals yet. She needs a place to follow them, a way to know each morning which ones come first, and a view of expected sales for the founder.

The monday CRM plugin for Claude matches all three needs, according to its Claude marketplace listing. It can build a pipeline, the structure that deals move through, from scratch. It can start the day with a ranked deal briefing, which puts deals in order. It can also spin up a forecast dashboard.

Because the plugin runs monday CRM in plain language, Lena can ask for each in ordinary words: the pipeline first, the briefing at the start of her day, and the dashboard when the founder asks for a forecast.